To mount the right volume when rescuing a session's files on self-hosted Claude Managed Agents, an operator needs its name, and the name depends on the deployment. Kubernetes deployments name the `/workspace` volume after the sandbox, as `workspace-<sandbox-name>`. Docker Compose deployments combine the project and the session ID instead, which gives `<project>-ws-<session-id>`.